# Decision guide: which environment variables to set for the Claude Code iMessage plugin

The iMessage plugin for Claude Code installs and runs with no environment variables. Inside a session, enter `/plugin install imessage@claude-plugins-official`, then exit and relaunch so that the server connects:

```sh
claude --channels plugin:imessage@claude-plugins-official
```

Four optional variables change its behavior, and each answers one question.

**Should outgoing messages carry a signature?** With `IMESSAGE_APPEND_SIGNATURE` at its default of `true`, the plugin adds `\nSent by Claude` to outbound messages. Set it to `false` to send without that line.

**Should SMS and RCS messages get through?** `IMESSAGE_ALLOW_SMS` defaults to `false`. Enabling it accepts inbound SMS/RCS in addition to iMessage, and the choice carries a risk. Self-chat, the conversation you have with yourself, always bypasses the plugin's access control, and SMS sender IDs are spoofable. A forged SMS that appears to come from your own number would therefore bypass access control. The plugin's README says: "Only enable if you understand the risk."

**Should runtime pairing stay available?** `IMESSAGE_ACCESS_MODE` has no default value. Set it to `static` when you want runtime pairing disabled and only `access.json` read.

**Where should state be stored?** The file `access.json` and the pairing state are kept in `~/.claude/channels/imessage`. Set `IMESSAGE_STATE_DIR` to override that directory.

| Variable | Default |
| --- | --- |
| `IMESSAGE_APPEND_SIGNATURE` | `true` |
| `IMESSAGE_ALLOW_SMS` | `false` |
| `IMESSAGE_ACCESS_MODE` | none |
| `IMESSAGE_STATE_DIR` | `~/.claude/channels/imessage` |